Students in Marta's language-practice app sometimes fail to enter a video room, and on other days they get in but the app stops reacting after they move from the lobby screen to the classroom. She built it in Unity on the Zoom Video SDK. The Zoom plugin in Anthropic's knowledge-work-plugins repository has a Unity troubleshooting guide, "Unity Common Issues," that lists checks for join and session event issues.

The guide says to verify that the token is valid and to verify the wrapper event binding order, meaning the sequence in which her code attaches handlers to the events of the Unity wrapper around the SDK. It also says to ensure that the scene lifecycle does not drop active handlers. For Marta, that means testing the token, reviewing when each handler gets bound, and confirming that the handlers are still attached once the lobby scene gives way to the classroom scene.